**Wording the prompt so the executor asks for advice**

When a task should include a consultation, some executors in the Claude API's beta advisor tool have to be steered through the prompt. A Python `messages` list for a `claude-opus-5-5` executor (the request's top-level model) can state it directly:

```python
messages = [{
    "role": "user",
    "content": "Design a caching layer for this service. Call the advisor before choosing an approach.",
}]
```

The same applies to Claude Opus 5.6, Claude Sonnet 5.5 and 5.6, and Claude Fable and Claude Mythos 5.1 and 5.2. These eight models in total reject forced `tool_choice`.